**Two deployments on two different old releases**

*Question:* We have self-hosted Claude Managed Agents in two places: a Kubernetes cluster on 0.18.0 and a Docker Compose box that I think is on 0.17.0. Should I bring the Compose box up to 0.18.0 first so they match, then move both forward?

*Answer:* That extra hop is unnecessary. Either deployment can go directly to 0.20.0, the current release, from any earlier one, and this holds on Kubernetes and on Docker Compose alike. The releases in between never have to be installed. Since you aren't sure what the Compose box runs, check the name of the `.tar.gz` archive it was installed from, because the release number is part of that name. Anything earlier than 0.20.0 should be upgraded.